Copy as image and Save as Artifact are options that appear when you hover over an inline visual, a diagram or interactive view Claude builds inside a chat answer. Copy as image gives you a picture to put in your notes. Save as Artifact keeps the interactive version, so you can reopen the sliders later or keep the visual past the conversation.